**The four-key HIPAA sample for Claude Code is pretty thin. Does Anthropic publish anything with sandboxing and network rules?**

Yes. A fuller `managed-settings.json` for organizations preparing for the HIPAA configuration on Claude Enterprise is available as `settings-hipaa.json`, accompanied by `README-hipaa.md`. Both are in the Claude Code settings examples at https://github.com/anthropics/claude-code/tree/main/examples/settings.

The example covers sandboxing, a network allowlist, credential protections, and local data retention. It goes further than the short sample, which sets only `forceLoginMethod`, `forceLoginOrgUUID`, `allowedProviders`, and `cleanupPeriodDays`. Your organization remains responsible for deciding what its environment needs and for confirming that its configuration meets those needs.